**My native event listener needs a reference to my C++/CLI wrapper object. I assume `gcroot` is just good style and I can skip it?**

No, it is required for this job. The UI Integration Guide for Zoom Video SDK Windows, in the Zoom plugin of anthropics/knowledge-work-plugins, marks `gcroot<T^>` as critical. It gives a native class a GC-safe reference to a managed object, which is how native code calls back into managed code. While native code holds that reference, `gcroot<T^>` prevents the .NET garbage collector from moving or collecting the object. The guide's warning is direct: "Without it, callbacks will crash." You get it by including `<vcclr.h>`:

```cpp
#include <vcclr.h>  // For gcroot

// Member of the native handler class
gcroot<MyLibraryWrapper::ManagedWrapper^> m_managed;  // GC-safe ref
```